Omar organizes a local developer meetup. He wants a poster and a rough picture of a landing page to show his co-organizers, and he doesn't need a working page yet.

In Claude Code, the `/design` command is the choice when the goal is to mock something up rather than build a page. It suits a UI, a screen flow, a landing page, or a poster. Omar runs it with a brief describing what to draw:

```text
/design a poster for a local developer meetup
```

Claude drafts artboards on one canvas and publishes it as a Claude Design artifact on claude.ai.

The command needs Claude Code v2.1.265 or later and a session where artifacts are available. Team and Enterprise organizations must have the Design template turned on, and Enterprise custom roles must include it.